Priya's code-cleanup bot edits files and runs shell commands directly on her build machine. She wrote it with the Claude Agent SDK, whose built-in tools run in her process against her own filesystem. She would prefer that this activity happen somewhere other than the machine she uses for releases.

Claude Managed Agents (beta) offers the same tools in a different place. Adding the agent toolset to the agent's `tools` list makes them run inside the session sandbox, working against `/workspace`. In Python:

```python
agent = client.beta.agents.create(
    name="Task Runner",
    model="claude-opus-5-6",
    tools=[{"type": "agent_toolset_20260401"}],
)
```

The sandbox handles code execution, file operations and bash, and built-in tools run there automatically. Since the tools now target `/workspace` instead of her disk, Priya gives the agent its input by uploading or mounting files as session resources.